**Matching the chart to a GKE cluster's DNS**

From version 1.34.1-gke.3720000, new GKE clusters run NodeLocal DNSCache by default, while Autopilot defaults to Cloud DNS for GKE. Installing Claude Managed Agents sandboxes with the `cma-sandboxes` chart means telling it which case applies. The value is `nodeLocalCache` for a Standard cluster on kube-dns with NodeLocal DNSCache, and `cloudDns` for a cluster on Cloud DNS for GKE. Either value belongs in the setting `gke.dns`, as in this example for the Standard case:

```yaml
gke:
  dns: nodeLocalCache
```